Getting Claude both switched on and equipped in a Slack channel that has just been cleared for use calls for two actions, one directly after the other. The switch comes from setting up the channel with `enabled` as `true` (`Enabled` for C# and Go developers). The tools come from attaching every Bundle, meaning a named set of access, that the channel requires, right away so that they are in place for the first session. Together these form the procedure for turning Claude on in an approved channel with the Claude Tag API, a beta limited to Claude Enterprise organizations.